`GONOSUMDB` and `GOPRIVATE` handle two cases of a Go module whose host is outside Anthropic's well-known list, in a `limited` Claude Managed Agents (beta) sandbox. `GONOSUMDB` is sufficient alone when `proxy.golang.org` has the version cached. Otherwise the module's host, and any other host storing its code, goes in `allowed_hosts`, and the agent sets `GOPRIVATE` before fetching. Either setting stops verification against `sum.golang.org`, so use them for trusted hosts only.

```bash
# Version already cached
go env -w GONOSUMDB=go.example.com

# Version not cached (host added to allowed_hosts)
go env -w GOPRIVATE=go.example.com
```